If a project has to run on a HIPAA-eligible feature, picking a different part of Claude Managed Agents (beta) doesn't change the outcome, because the ineligibility reaches every sub-feature of the product. One of those sub-features lets an agent author a program that directs many agents and merges what they return. Its name is dynamic workflows, and neither it nor the workflow runs that it starts is eligible for HIPAA.